**Pausing access to a tool for one phase of a task**

An agent on the Claude Messages API may need a tool switched off during one phase and back on afterward. Switching it off needs a reference to the tool, never its definition, even when the `inline-tools-2026-09-15` beta header is in use. Switching it on again has two routes: re-offer it by reference or define it again, either way with a `tool_addition` block in a later `role: "system"` message. The block that does the withdrawing is `tool_removal`, with `tool` set to a reference such as `{"type": "tool_reference", "name": "get_weather"}`.